A project lead asked for a drug landscape and wants to know what arrives at the end and what happens if she requests edits. At the close of the asset-comps synthesis phase (anthropics/life-sciences GitHub repository), Claude is told to update `waypoints/progress.json`, keeping the notes already in `iteration_notes`:

```json
{
  "complete": true,
  "output_file": "competitive_map.md",
  "current_phase": "synthesis",
  "iteration_notes": "[the notes so far, with this phase's added]"
}
```

Claude then sends her the report path and a one-paragraph headline. If she asked for the map itself as the reply, it sends the file's text word for word instead, without reformatting it or breaking its paragraphs into lists. If she asks for changes, `complete` is set back to false until those changes are written.